A bookkeeper who writes a little Python asks Claude to pull the vendor and total from invoices, then picks the answer apart with regular expressions that break whenever the wording shifts.

Structured output validation in the Python Agent SDK replaces that parsing. He passes a plain `dict` to the `output_format` field of `ClaudeAgentOptions`. Two fields are required: `type`, which must be `"json_schema"`, and `schema`, which holds the JSON Schema definition used to validate the output.

```python
from claude_agent_sdk import ClaudeAgentOptions

options = ClaudeAgentOptions(
    output_format={
        "type": "json_schema",
        "schema": {
            "type": "object",
            "properties": {
                "vendor": {"type": "string"},
                "total": {"type": "number"},
            },
            "required": ["vendor", "total"],
        },
    },
)
```

The outer `type` selects JSON Schema validation, while the `type` keys inside `schema` belong to his own schema.